**Surely a URL that Claude wrote itself can never be passed between agents and fetched, since Claude's own output doesn't count?**

There is an exception. In a multiagent session on Claude Managed Agents (beta), `web_fetch` opens a URL from another agent only when that URL reached the other agent through an accepted place, such as user message text or the address of a web search result. Claude's own output isn't accepted, but the result of a custom tool that Claude called directly is, unless it is marked `is_error: true`. That stays true even when Claude wrote the text. For example, if a custom tool echoes its input back, a URL that Claude put in the input appears in the result and counts. An `allowed_domains` list on `web_fetch` still limits which sites get opened.